**Which env vars do I set on the Agent Proxy container in k8s?**

The example pod for the Claude Code self-hosted Agent Proxy sets six. Four point at files: the Agent Proxy key, the interception certificate authority (CA), and the TLS certificate and private key. Two set addresses: the listener that runners connect to on port 8443, and the health listener on port 8081.

```yaml
env:
  - name: SELF_HOSTED_AGENT_PROXY_KEY_FILE
    value: /etc/agent-proxy-key/agent-proxy-key
  - name: SELF_HOSTED_AGENT_PROXY_CA_FILE
    value: /etc/agent-proxy-tls/interception-ca.pem
  - name: SELF_HOSTED_AGENT_PROXY_TLS_CERT_FILE
    value: /etc/agent-proxy-tls/tls.crt
  - name: SELF_HOSTED_AGENT_PROXY_TLS_KEY_FILE
    value: /etc/agent-proxy-tls/tls.key
  - name: SELF_HOSTED_AGENT_PROXY_LISTEN_ADDR
    value: ":8443"
  - name: SELF_HOSTED_AGENT_PROXY_HEALTH_ADDR
    value: ":8081"
```

These paths assume that the key's Secret is mounted at `/etc/agent-proxy-key` and the CA and TLS Secrets at `/etc/agent-proxy-tls`. Avoid mounting the key at `/etc/agent-proxy/agent-proxy-key`, because the `doctor` command refuses a Secret volume's linked files there.